**Push mode and `events/stream` in the MCP Events client SDK**

`events/stream` is the long-lived request behind push mode in the MCP Events extension. According to the non-normative SDK guidance of SEP-3415 (created 2026-10-05), the client SDK opens one stream per subscription, listens for notifications, and routes each by `_meta["io.modelcontextprotocol/subscriptionId"]`. Adding a subscription opens a new stream, and removing a subscription cancels the stream that belongs to it. On HTTP/1.1 every stream is its own TCP connection, so SDKs SHOULD prefer HTTP/2 when many subscriptions are active.